By default, the metrics and events that Claude Code exports through OpenTelemetry carry session identifiers (`session.id`, plus `ccr.session.id` on cloud sessions) and account identifiers (`user.account_uuid` and `user.account_id`). To manage cardinality, the number of distinct attribute values your backend tracks, you can drop either group separately. Session attributes disappear when `OTEL_METRICS_INCLUDE_SESSION_ID` is changed from its default of `true` to `false`, and account attributes disappear with the same change to `OTEL_METRICS_INCLUDE_ACCOUNT_UUID`.